Someone who wants leases abstracted as part of a wider review of commercial real estate deal documents does not have to add CREparser Lease Abstraction as well. Lease abstraction is already part of CREparser Deal Review, the Claude marketplace plugin that also handles rent rolls, T12 operating statements, offering memoranda and loans, and its listing states that the lease-focused product is not needed alongside it.